The output token limit (`max_tokens`) can be changed while the Claude SDK tool runner is looping. The tool runner is the beta helper that runs tools and handles the request/response cycle. Three further mid-loop changes are SDK-dependent: appending messages, retrying a turn, and editing a tool result before it is first sent. Shortening the history has its own mechanism, which is to compact the conversation.